After a tough negotiation with a software vendor, a commercial counsel decides the team should hold a firmer line on automatic renewals. She needs to know where that stance is kept and what else sits alongside it.

In the commercial-legal plugin from Anthropic's claude-for-legal repository, it belongs to the Playbook positions group of the practice profile, the team configuration that the plugin's cold-start interview writes. Playbook positions are the substantive contract positions. They cover liability caps, indemnity scope, IP ownership, data protection, termination, auto-renewal and price escalation, together with the fallbacks for each.

To update her auto-renewal stance or its fallback, she runs `/commercial-legal:customize` and picks Playbook positions or describes the change in her own words. The skill handles that single change, so she does not need to repeat the whole interview.